Cost and usage endpoints in the Claude Enterprise Analytics API have their own freshness model, separate from the daily snapshots of the engagement and adoption endpoints. Their data is typically available within 4 hours of the usage that produced it, though it might take up to 24 hours. Reported values can change later, and no fixed date exists after which a month's values are final.